Restricting Claude API access by AWS account, organization, principal, or a caller-supplied tag is possible with STS-based Workload Identity Federation (WIF). The federation rule takes a `condition` written in Common Expression Language (CEL), and that condition can match `aws_account`, `org_id`, `principal_id`, or `request_tags`. The tags are present only as the workload passed them when requesting the token. In an AWS STS web identity token, all of these are grouped under one claim, `https://sts.amazonaws.com/`.